"Half the team sees the chart and half sees a gray sentence." That was the bug report Wen received after shipping a Claude Code mod that shows a build-time chart in a pane, which is the sidebar or framed region a mod can open.

The chart is an `Image` element, and the difference comes from which terminal each person uses. A mod's `Image` draws as a picture in three terminals:

* kitty 0.28 or later
* Ghostty
* iTerm2 3.5 or later, with Claude Code v2.1.305 or later

In any other terminal, Claude Code shows the element's `alt` text, dimmed, where the picture would be. Wen can ask each teammate for their terminal and its version, and ask iTerm2 users for their Claude Code version too. A supported terminal can still show the `alt` text in some cases, such as inside GNU screen or in a background session.